**Markdown to Word plugin for Claude: Word files only?**

No, there is a second output. Pagespool's Markdown to Word plugin can also make an EPUB book of the same text. EPUB is an e-book format for e-readers, and the plugin's listing names Kobo and Kindle as examples of such devices. The Word document (.docx) is the output the plugin is named for, and it suits text you want to keep editing. The EPUB suits text you want to read on an e-reader. Either one starts from Markdown, for instance your notes or a README.